The infrastructure engineer for a weather alert service is filling in a planning table for a new Python component that calls Claude. One column asks how the component can prove who it is. Every example he has read passes a secret string to the client, so he is about to write that this is the only method.

That entry would be incomplete. Using the Claude API from the Anthropic Python SDK comes with more than one authentication option, and Workload Identity Federation is among them. The familiar route is an API key, which `Anthropic()` reads by default from the `ANTHROPIC_API_KEY` environment variable.

His table should therefore list Workload Identity Federation alongside the API key. Claude Platform's Authentication page covers the available options, and he can compare them there before choosing one for the alert service.